A skill inside a new plugin cannot share its name with an organization skill when the plugin is headed for a Claude Enterprise organization's library marketplace. There are two fixes: give the plugin's skill a different name, or go to claude.ai and remove the organization skill. The Plugins API signals this clash on `POST /v1/organizations/plugins` with status `409` and the error code `skill_name_taken`.